`isAgentMessage()` tells whether an event on a Claude Managed Agents session stream is a message from the agent. Once it returns true, `asAgentMessage()` gives the typed event, and `content()` gives its content blocks. Calling `text()` on a block yields an optional text block, so `ifPresent` prints only the blocks that hold text. In the Anthropic Java SDK, where session events are under `client.beta().sessions().events()`:

```java
if (event.isAgentMessage()) {
    event.asAgentMessage().content().forEach(block -> block.text().ifPresent(textBlock -> System.out.print(textBlock.text())));
}
```

The inner `textBlock.text()` call returns the text that is printed.